Agents in Claude for Financial Services carry synced copies of the skills they use, so a skill written once has to be propagated to every agent that bundles it. The contributor first places it in the source location, `plugins/vertical-plugins/<vertical>/skills/`, and afterwards runs:

```bash
python3 scripts/sync-agent-skills.py
```

The change reaches Anthropic's anthropics/financial-services repository the same way as any other edit to its markdown and YAML files: by forking, editing and opening a pull request.